# Troubleshooting: API requests stopped after using a plan's monthly API credits

**Applies to:** a Claude Console organization linked to a Claude Max, Ultra, or Team plan, which receives that plan's monthly credits for the Claude Platform.

**Symptom:** Claude API requests from the linked organization worked earlier and have now stopped.

**Likely cause:** The monthly credits are spent and the organization has no other credits. In that situation requests stop until the next monthly credits arrive. Anthropic never charges the usage to your Claude plan, so the subscription does not act as a fallback.

**How to check:** Open the **Billing** page in the Claude Console at platform.claude.com/spending/billing. Every credit is listed there with its amount and its expiry date. Don't count on leftovers from an earlier cycle: unused monthly credits expire when the billing cycle ends and never roll over.

**Fixes:**

1. Buy credits in the Console.
2. Turn on auto-reload in the Console.
3. Wait for the refresh. New credits come each billing cycle, shortly after the plan payment goes through. Annual plans receive them monthly.

**How the outcome differs by setup:**

| Organization's situation | What happens when monthly credits run out |
| --- | --- |
| Has purchased credits or auto-reload | Usage continues and draws from those |
| Has no other credits | API requests stop until the next monthly credits |
| Is invoiced through Anthropic sales | Usage beyond the credits is billed as usual |

If your organization has purchased credits left or auto-reload enabled, spending the monthly credits does not by itself halt requests.